**What should go in the description line of an Agent Skill's SKILL.md, and are there limits on it?**

The `description` field in the SKILL.md frontmatter has to state two things: what the skill does and when to use it. Both matter because the agent matches requests against this text, so it is how a skill gets picked for a task. Anthropic's January 22, 2026 article on Agent Skills also lists the format limits. The description can't be empty, it has a maximum of 1,024 characters, and it can't include XML tags. It is one of the two required frontmatter fields, the other being `name`.